**Who can make a required plugin optional?**

*Q: Claude Code says a plugin "is required by your organization and can't be disabled here" and tells me to contact my admin. Which admin do I ask, and where do they go to change it?*

Ask an Owner of your claude.ai organization. The message appears for a plugin synced from claude.ai to Claude Code that the organization has marked as required. The Owner changes that status on the plugins page in **Organization settings**:

```text
https://claude.ai/admin-settings/skills?tab=inventory
```

While the plugin is marked required, both `claude plugin disable` and the **Installed** tab in `/plugin` refuse to turn it off, and the plugin stays enabled. Send the Owner the plugin's name as the message shows it, along with that link.